**Questions and answers: the Bash tool in Claude Code 2.1.113 to 2.1.117**

The Bash tool is how Claude Code, Anthropic's agentic coding tool, runs shell commands.

*Why would the `Glob` and `Grep` tools be absent?*
On native macOS and Linux builds, version 2.1.117 replaced them with embedded `bfs` and `ugrep`, available through the Bash tool. The changelog gives the benefit as faster searches with no separate tool round-trip. Nothing changed for Windows or for builds installed from npm.

*What happens when `gh` hits GitHub's API rate limit?*
Since 2.1.116 the Bash tool surfaces a hint, so that agents can back off instead of retrying. That release also made `/doctor` openable while Claude is mid-response, and let `/config` search match option values, so "vim" leads to the Editor mode setting.

*Does putting `sudo` in front of a command escape a deny rule?*
It does not, as of 2.1.113. Deny rules match commands inside exec wrappers such as `env`, `sudo`, `watch`, `ionice` and `setsid`.

*Does the allow rule `Bash(find:*)` approve every `find`?*
No. Version 2.1.113 removed auto-approval for `find -exec` and `-delete`.

*How are removals guarded?*
Two security fixes apply. On macOS, 2.1.113 classed `/private/{etc,var,tmp,home}` paths as dangerous removal targets under `Bash(rm:*)` allow rules. In 2.1.116, sandbox auto-allow stopped bypassing the dangerous-path safety check when `rm` or `rmdir` targets `/`, `$HOME` or another critical system directory.